**Q: I'm still poking around a codebase and haven't decided on an approach. Which kind of Claude Code loop fits that stage?**

A turn-based loop, the kind you start with each prompt you send. The summary table in the Claude Code article "Loop engineering: Getting started with loops" recommends it for moments when you're exploring or deciding. What you hand off to Claude in this loop is the check, meaning the verification of the work. The tool to reach for is a custom verification skill: you write your manual checking steps into a SKILL.md file so Claude can verify more of its own output.